To see which local sessions exist across the organizations an API key is allowed to read, a caller of the Claude Compliance API sends a GET request to the local sessions path. Remote sessions have a separate listing, so this request covers only the local kind. The operation is named "List local sessions" and belongs to the Sessions endpoints:

```
GET /v1/compliance/apps/sessions/local
```